**Tokio features for the Claude Rust starter: which ones?**

Enable `macros` and `rt-multi-thread`. The Rust quickstart for the Claude API depends on two crates: `anthropic`, which is the Anthropic Rust SDK, and Tokio with those two features switched on. Create the project and add both:

```bash
cargo new claude-quickstart && cd claude-quickstart
cargo add anthropic
cargo add tokio --features macros,rt-multi-thread
```

Your program then replaces the contents of `src/main.rs`, where the entry point is an `async fn main()` marked with `#[tokio::main]`. Start it with:

```bash
cargo run
```

Set up credentials before running, by signing in with `ant auth login` or by exporting `ANTHROPIC_API_KEY`, and the SDK uses them automatically.